The `MediaType` field of a document source, like its `Type` field, can stay unset in Go code that calls `anthropic.NewDocumentBlock`. The Anthropic Go SDK sets both automatically when it builds PDF or document input for the Claude API. What the caller writes is the content itself, such as a base64 string in the `Data` field of `anthropic.Base64PDFSourceParam`.

```go
doc := anthropic.NewDocumentBlock(anthropic.Base64PDFSourceParam{Data: b64})
```